Pricing data that spans more than one day cannot be pulled from TRES Finance's hourly pricing report in a single export, so the user needs to generate several. The reason, as stated in the tres-report-advisor skill of the TRES Finance plugin for Claude Code, is that one export is limited to a single 24-hour period. The report in question is Asset Fiat Values, whose API type is `DAILY_ASSET_PRICING`.